A commuter app asks Claude, on `claude-opus-5-5`, to pull service alerts from a transit operator's website. The site is often slow, and the app's browser code boils every exception down to three words before passing it along.

For the browser use tool (`browser_toolset_20260801`), the text of an `is_error: true` result is what the model reads when it adapts its next move, so that text should carry the cause and, if there is one, the remedy. `Error: navigation failed` offers nothing to act on. This version names the address and the limit that was hit:

```text
Error: Navigation to https://example.com/status timed out after 30 seconds. The page may be unavailable.
```

Element references such as `ref_3` deserve the same treatment, with the recovery step spelled out:

```text
Error: ref_3 is stale or not found on the current page. Re-read the page to get fresh references.
```

The result also echoes `"toolset_name": "browser"` and omits `browser_state`.